A hook author who wants to give Claude feedback and keep the turn going, without the outcome being labeled a hook error, got a way to do so in Claude Code 2.1.163. The change named two hook types, Stop and SubagentStop. Either one can pass its feedback along by returning this field:

```
hookSpecificOutput.additionalContext
```